**The `compaction` setting**

The `compaction` setting on a Claude API request asks Claude to summarize a conversation. It belongs to server-side compaction, a beta feature that needs the header `compact-2026-09-04`. In the Python SDK it is written as:

```python
compaction={"type": "summarize"}
```

It goes on one extra request, separate from the agent's normal ones. That request carries the whole conversation along with the same system prompt and the same tools as the other requests, so Claude knows what the agent is working on when it writes the summary.